**My understanding is that the finance-manage skill in Windsor.ai for Finance can edit records in all six supported services, Xero and PayPal included. Is that so?**

That overstates it. The finance-manage skill is described as making confirmed changes in two services, Stripe and QuickBooks Online, through Windsor.ai. On the Stripe side it creates customers and subscriptions. For QuickBooks transactions it can create, import, update, recategorize, void and delete them. All six services, which are Stripe, QuickBooks, PayPal, Xero, Chargebee and Braintree, are covered by the plugin's reporting skill, finance-insights. Windsor.ai for Finance is the Claude plugin made by Windsor.ai that contains both skills.